A design engineer wants Claude to work with the bracket he is modelling in his CAD program. He has been searching Claude's settings for a switch and hasn't found the step there. His program is Autodesk Fusion, and he uses the Claude for Manufacturing plugin.

The switch is inside Fusion itself. The plugin's `known-systems.md` reference says to open the Fusion desktop app, go to *Preferences → General → API*, and enable **Fusion MCP Server**. The integration is for the desktop app only.

Two conditions apply. The server runs locally on the engineer's own machine, and it needs Fusion open with a document, so he should keep his bracket design open while he works with Claude. The plugin's `design-space-explore` and `rfq-to-quote` skills are built on Fusion. If he changed the server's port from 27182, he also has to set `FUSION_MCP_PORT`.